**Q: I assumed law firms would be the quickest to pick up Spellbook, since contracts are their billable work. Is that right?**

A: Not according to Anthropic's case study on Spellbook, the company whose Claude-powered agents draft and review contracts. It reports that in-house legal teams, meaning lawyers who work within a company, were adopting the product fastest. The stated reason is that every contract such a team automates makes the business it supports faster. Scott Stevenson, Spellbook's CEO, said of these teams, "They were just waiting for something that actually worked." Law firms were also among Spellbook's customers, alongside in-house teams at companies like LG, Dropbox, and eBay. The case study adds that in-house teams see thousands of contracts flow through them every year.